The policy-monitor skill in Anthropic's claude-for-legal repository sorts the gaps it finds between a company's AI policy and its practice into two classes. A gap is REQUIRED when the policy misrepresents current practice. A gap is ADVISABLE when the policy is silent on the matter. This classification is a step of the skill's sweep mode, coming after approved practices have been compared with the policy commitments and the use case registry. The skill is part of the ai-governance-legal plugin.